**The Anthropic Computer Use Demo container is up, but it opened four ports and I'm lost. Which one do I visit?**

Start with http://localhost:8080 in your browser. That address serves the combined interface, which shows the agent chat and the desktop view together. The other three ports are alternative access points:

- http://localhost:8501 shows only the Streamlit interface, the app for interacting with the agent loop.
- http://localhost:6080/vnc.html shows only the desktop view.
- `vnc://localhost:5900` is a direct VNC connection, meant for VNC clients.

Each of the demo's `docker run` commands publishes all four ports with `-p 5900:5900`, `-p 8501:8501`, `-p 6080:6080` and `-p 8080:8080`.